An invoice-reconciliation service starts a stopwatch when its Claude agent begins a batch. After the team started sending the first instruction together with the create request, the stopwatch never started and the code guarding it blocked indefinitely.

The guard waits to see the session move from `idle` to `running`. In Claude Managed Agents, a session created with a non-empty `initial_events` array is created directly in `running` and never passes through `idle` on the way, so a client that waits for that transition waits forever. The signal to use is `status` on the create response. In Python:

```python
session = client.beta.sessions.create(
    agent=AGENT_ID,
    environment_id=ENVIRONMENT_ID,
    initial_events=[
        {"type": "user.message", "content": [{"type": "text", "text": "Reconcile the March batch."}]},
    ],
)
print(session.status)
```

Sessions created without `initial_events`, or with an empty list, still begin in `idle` and start no work.